**We have a lot of workspaces to attach to one telemetry destination. Am I right that I have to add them one request at a time, and is there a ceiling?**

One-at-a-time changes are only one of two options in the Claude API. You can add or remove a single workspace on an `include` or `exclude` destination's workspace list, or you can replace the entire list in one update to the destination, sent as `POST /v1/organizations/telemetry_destinations/{destination_id}`. For a large batch, the full replacement saves many separate calls. There is a ceiling, though: a workspace list holds at most 1,000 workspaces, whichever way you build it.